**Q: Someone told me auto mode in Claude Code is only for direct Anthropic customers. We're on Bedrock with Sonnet 4.6. Out of luck?**

That's mistaken: auto mode is available on every Claude Code provider, Amazon Bedrock included. Your Claude Code version matters, though.

On Amazon Bedrock, Google Cloud (Google managed), and Microsoft Foundry, these minimums apply:

- With Opus 4.6 or Sonnet 4.6, auto mode requires Claude Code v2.1.328 or later.
- With Haiku 5.5, it requires Claude Code v2.1.293 or later.

For Sonnet 4.6 on Bedrock, you need v2.1.328 or newer. Those two version conditions are specific to the three providers above. Auto mode is also available with a Claude subscription, the Anthropic Console, Claude Platform on AWS, and Google Cloud (Anthropic managed).